**`defer_loading` written out for the default members**

`defer_loading` defaults to `false` in the Claude API's browser use tool and must resolve identically on every enabled member. With the four optional members off, deferring the definition for tool search means setting it on the other 27:

```json
{
  "type": "browser_toolset_20260801",
  "configs": {
    "navigate": { "defer_loading": true },
    "screenshot": { "defer_loading": true },
    "zoom": { "defer_loading": true },
    "left_click": { "defer_loading": true },
    "right_click": { "defer_loading": true },
    "middle_click": { "defer_loading": true },
    "double_click": { "defer_loading": true },
    "triple_click": { "defer_loading": true },
    "hover": { "defer_loading": true },
    "left_click_drag": { "defer_loading": true },
    "left_mouse_down": { "defer_loading": true },
    "left_mouse_up": { "defer_loading": true },
    "mouse_move": { "defer_loading": true },
    "scroll": { "defer_loading": true },
    "scroll_to": { "defer_loading": true },
    "type": { "defer_loading": true },
    "key": { "defer_loading": true },
    "hold_key": { "defer_loading": true },
    "wait": { "defer_loading": true },
    "read_page": { "defer_loading": true },
    "find": { "defer_loading": true },
    "get_page_text": { "defer_loading": true },
    "form_input": { "defer_loading": true },
    "new_tab": { "defer_loading": true },
    "list_tabs": { "defer_loading": true },
    "switch_tab": { "defer_loading": true },
    "close_tab": { "defer_loading": true }
  }
}
```

Partial deferral isn't allowed.